**File reads and edits that fail once Desktop disconnects**

Claude can become unable to read or edit files on a remote machine after Claude Desktop disconnects from an SSH session, which can delay or end a task left running there. Leaving Desktop connected until the task finishes is the precaution. It applies when your organization restricts the folders that sessions are allowed to use, so check for folder restrictions before you close your laptop or quit Desktop.